`authorization: Bearer` is the header that carries an access token in a direct HTTP request to the Usage and Cost Analytics API (beta); it takes the place of `x-api-key`. With the Anthropic SDK or the `ant` CLI, the token goes in the `ANTHROPIC_AUTH_TOKEN` environment variable instead. Setting that variable is not enough by itself: `ANTHROPIC_API_KEY` has to be unset, because both tools choose the key whenever the two variables are present.